**Chats that skip history, search, and memory**

Claude Desktop on third-party platforms (3P) can offer a kind of chat that never shows up in the user's history or search and in which Claude uses no memory. These incognito chats exist from version 20.10192.0, but users don't have them until an administrator opts in. Two cautions apply. Older versions don't know the key, so devices need updating beforehand. Also, a deleted incognito chat is gone for good, which rules the feature out where conversations must be kept. To opt in, set `incognitoChatsEnabled` to `true`.